`await client.messages.create({ ... })` produces the value that the Claude API TypeScript quickstart stores in the constant `message`. The object passed in has three keys: `model` set to `"claude-opus-5-6"`, `max_tokens` set to `1000`, and `messages` holding one user message. Afterwards the program walks `message.content` and calls `console.log(block.text)` wherever `block.type === "text"`.

```typescript
import Anthropic from "@anthropic-ai/sdk";

const client = new Anthropic();

const message = await client.messages.create({
  model: "claude-opus-5-6",
  max_tokens: 1000,
  messages: [{ role: "user", content: "Summarize how a heat pump works." }]
});

for (const block of message.content) {
  if (block.type === "text") {
    console.log(block.text);
  }
}
```